**I assumed Claude can only work with PDFs I upload. Is that all I need for the literature review workflow on Claude Academy?**

No. Claude Academy's literature review workflow has one piece of required context: connecting PubMed to Claude. With PubMed connected, Claude can search the full PubMed database, so it isn't limited to the papers you already have. That connection is what allows the workflow to start with discovery, where Claude finds relevant papers from your research question. Uploads still have a place later, when you work through individual papers and Claude organizes the findings. Set up the PubMed connection before you ask Claude to search.